**Diagnostic/Disease Criteria in the clinical-trial-protocol skill**

Diagnostic/Disease Criteria are the first group of inclusion criteria in the clinical-trial-protocol skill, part of Anthropic's anthropics/healthcare repository. Claude writes 2-3 of them. They state how the diagnosis is confirmed, whether histologically, by imaging or by clinical criteria, and they name the staging system. They also set the required disease stage or severity, specifying measurable disease if that applies, and they give the duration of disease when it is relevant to the trial.